**Q: I've got the Claude Tag Admin permission and want to stop people from DMing Claude in Slack. I should be able to do that myself, shouldn't I?**

No, only an Owner of your Claude organization can change that toggle. For Claude Tag, the Claude app that works in Slack, the Owner goes to `claude.ai/admin-settings/claude-tag`, selects **Edit** on the **Direct messages** row, and turns off the **Allow direct messages** toggle. After that, Claude is reachable only in channels. As a Claude Tag admin you can change the **Respond in all channels** switch and the **Enable Claude Tag** switches, but direct messages need an Owner. Healthcare organizations turn direct messages off as part of keeping protected health information away from Claude.